The head of quality at an insurance software company funded a CI suite that retests the coding agent after configuration changes, and now finance asks how she will know it is working. Anthropic's AI-native SDLC playbook calls such a suite continuous evals and lists its measures. There are two leading indicators. One is the eval pass rate over time, which the suite reports on every run. The other is how long a production incident takes to become a permanent eval, since the playbook has every incident turned into a regression test in the suite. The lagging indicator compares regressions caught in CI with regressions found in production, derived from the incident tracker. She can take pass rates straight from the suite's runs and draw the comparison from tracker records.